**`schema_enforcement_failed`: the exception to appending the last `content`**

`schema_enforcement_failed` names a rare outcome at the end of a turn in Resumable Messages, the Claude API beta (header `resumption-2026-10-08`) that lets one assistant turn run over several requests. Normally, a turn that ends with a value such as `end_turn` has its last `content` added to the `assistant` message that collected the earlier blocks. In this case the application drops the response, adds none of it to that message, and leaves its tool calls unrun.